Curly braces fill the token file in a car-wash loyalty app's GitHub Actions job. The developer redirected GitHub's whole response to disk, when the file should hold only the signed token that proves the run's identity to the Claude API.

That token is the OIDC JSON Web Token (JWT) used by Workload Identity Federation (WIF), which exchanges it for a short-lived Anthropic access token. The fetch step does three things: it presents `ACTIONS_ID_TOKEN_REQUEST_TOKEN` as a bearer credential, adds the audience `https://api.anthropic.com` as a query parameter on `ACTIONS_ID_TOKEN_REQUEST_URL`, and keeps just the `value` field with `jq`.

```yaml
- name: Fetch GitHub OIDC token
  run: |
    curl -sS -H "Authorization: Bearer $ACTIONS_ID_TOKEN_REQUEST_TOKEN" \
      "$ACTIONS_ID_TOKEN_REQUEST_URL&audience=https://api.anthropic.com" \
      | jq -r .value > "$ANTHROPIC_IDENTITY_TOKEN_FILE"
```

The job needs the `id-token: write` permission, and `ANTHROPIC_IDENTITY_TOKEN_FILE` is the path from which the Anthropic SDK reads the JWT.